Lesson plans in a music teacher's iPad app come from Apple's on-device language model, and the longer ones keep turning out thin. The developer wants a larger model running on a server, while the app stays inside Apple's Foundation Models framework, where the rest of its generation code lives.

Claude for Foundation Models covers this case. It is a Swift package, published at `https://github.com/anthropics/ClaudeForFoundationModels`, that adds Claude to the Foundation Models framework on Apple platforms as a server-side language model. Once it is installed, the lesson planner can hand Claude to a `LanguageModelSession` and leave the framework in charge of the conversation.

The package is in beta. It needs Xcode 27 (beta) and iOS 27, macOS 27, visionOS 27, or watchOS 27, which are also betas, and its APIs might change before the beta ends.